**Postmortem: three 400 errors from a scheduling agent on Claude Opus 5.5**

Our scheduling agent calls the Claude Messages API with Claude Opus 5.5 and adds operator instructions by appending `role: "system"` messages to `messages`. These are mid-conversation system messages, which select models support. Three request shapes failed during rollout, and each broke a placement rule for a system message that carries content, meaning one that holds `text`, `tool_addition` or `tool_removal` blocks.

*Failure one: the opening instruction.* New sessions began with a system message stating office hours. A content-carrying system message cannot be the first entry in `messages`. We moved the text to the top-level `system` field, where instructions that apply from the start belong.

*Failure two: the policy update.* A background job appended an instruction right after Claude's ordinary text reply. The preceding turn must be a `user` turn, including one made of `tool_result` blocks, or an `assistant` turn that ends in a server tool result. A plain reply is neither. The job now waits for the next user turn.

*Failure three: the slow calendar lookup.* While a client tool ran, two system messages were queued after the `tool_use` block: an empty one that set the effort level and one with text. We assumed that the API would check them separately. Consecutive system messages are judged as one group, and the text message brought the content rules onto both. The group sat between a `tool_use` block and its `tool_result`, which is never allowed.

*Fix.* The agent now inserts queued messages after the `tool_result` turn. It also checks what follows them, because a content-carrying system message has to precede an `assistant` turn or end the array.